**`listLegalHoldFiles` and `downloadLegalHoldFiles`**

`listLegalHoldFiles` and `downloadLegalHoldFiles` are two GET operations in the Zoom Team Chat API that work on the files of a legal hold matter. The first lists the legal hold files for the matter named by `{matterId}`. The second adds `/download` to that path and downloads them. Both appear under the Legal Hold tag in the Zoom plugin's Team Chat reference.

```
GET /chat/legalhold/matters/{matterId}/files           listLegalHoldFiles
GET /chat/legalhold/matters/{matterId}/files/download  downloadLegalHoldFiles
```